Budgeting tokens for a multi-turn Claude conversation means counting reasoning along with the visible messages. Reasoning uses context window space, and what remains from previous turns is treated as input. How much remains cannot be stated once for all models, since each Claude model determines which earlier pieces it keeps. Those pieces are thinking blocks, and thinking block clearing is the way to recover their space.